**Where are multi-organization admin keys issued?**

**Q:** Parent org, several child orgs, one Claude Admin API key that reads the others too. Need to replace it. Where?

**A:** Replacing a key that reads other organizations follows the rules for keys under Centralized Management. A key that works across all organizations under a parent organization is created on the API keys page of admin.claude.com (https://admin.claude.com/api-keys), under **Identity and access**.

Two conditions apply: the parent organization must be enrolled in Centralized Management, and it must include a Claude Enterprise organization. If either is missing, create a key in each organization instead.

The role required depends on the scopes. Compliance API scopes need a parent organization owner, and a key with group scopes only needs a parent organization owner or admin.